The lead developer of a small game studio wants her team to work with everything Anthropic's developer interface offers from the start of the project. The studio already pays its cloud bills to AWS and logs in there, and she would like Claude to fit that arrangement.

Claude Platform on AWS matches both wishes. As Anthropic's on-demand webinar "Enterprise Transformation with Claude on AWS: Paths to Production" describes it, this path gives access to the full Anthropic API, the interface through which programs call Claude, while AWS handles billing and sign-in. The webinar says it is built for teams that want frontier developer features from day one.

For the studio, the developers build against the full Anthropic API, they sign in through AWS, and the charges are billed by AWS. It is one of four ways to run Claude on AWS that the webinar presents.